**Maximum image size in the Claude API**

The maximum image size in the Claude API is 10MB per image. It applies to each image individually, and it is measured after base64 encoding, the step that turns an image file's bytes into a text string. A developer checking an image against this limit should therefore look at the size of the encoded data rather than the size of the original file.